Reaching public package registries such as PyPI or npm from a cloud environment with `limited` networking, beyond the hosts named in `allowed_hosts`, depends on one setting in the Anthropic Terraform provider: `config.cloud.networking.limited.allow_package_managers` on `anthropic_beta_environment`. A newly created environment has it set to `false` unless told otherwise, and specifying `packages` makes `true` mandatory.

```terraform
cloud = {
  networking = { limited = { allow_package_managers = true } }
  packages   = { pip = ["pandas", "numpy"] }
}
```

If the setting is later dropped from the configuration, its existing value stays.